Take an agent on `claude-sonnet-5-6` whose request has a memory tool, a server tool, an MCP connector tool, the `wait` tool and its own `run_tests` tool. Just one of them can be answered at once with `status: "running"` and finished later: `run_tests`. The Messages API reserves async tools for custom tools that the request defines. The memory tool is excluded as an Anthropic-schema client tool, a group that also holds bash, text editor and computer use, and the other three are excluded too.